The ticket says only "we use Claude on Google Cloud". A developer at a publishing house must build a style checker that passes house style rules to Claude with their titles and links, and would like to run it on Managed Agents.

The feature for passing such rules is search results (`search_result` content blocks), and the ticket leaves out the detail that decides the design. Two Google Cloud offerings exist, and they differ. Claude Models on Google Cloud (Anthropic managed) lists search results for both the Messages API and Managed Agents. Claude Models on Google Cloud (Google managed) lists them only for the Messages API. All models are covered in each case.

On the Google managed offering, the checker sends the blocks through the Messages API, in a user message or a tool result. On the Anthropic managed offering, Managed Agents is possible too, but it takes the blocks only in tool results, and `agent.message` events include no citations.